**Deciding what a response shows of filtered pages**

A team building a patent-watching agent notices that its API responses contain whole retrieved pages, even when Claude ran code over those pages and worked only from the extract. They want to know whether they have any say over this.

The web fetch tool offers `response_inclusion`, which requires `web_fetch_20260318` or later. Its scope is specific: it governs how fetch result blocks show up in the response when a code execution call consumed the result and completed in that same response. Such calls arise with dynamic filtering, in which Claude runs code to filter fetched content before it reaches the context window.

The default value, `"full"`, explains what the team sees, since the blocks stay in the response. Choosing `"excluded"` removes them. On Microsoft Foundry, deployments hosted on Azure do not offer response inclusion.